Anthropic's pptx skill in the anthropics/skills repository gives Claude a list of safe fonts for PowerPoint decks: Arial, Calibri, Cambria, Times New Roman, Courier New, Bookman Old Style and Century Schoolbook. "Safe" means that a font renders true-to-width in the skill's LibreOffice-based visual QA preview and also ships with Office. These fonts are for body text and anything where fit matters. For headers with personality at zero QA risk, the skill pairs a serif header (Cambria, Bookman Old Style or Century Schoolbook) with a sans body (Calibri or Arial).